Even after an installation from the offline installer, Claude Desktop on third-party (3P) continues to ask `downloads.claude.ai` for the model catalog unless it is configured otherwise. There are two ways to stop those requests. An organization that hosts a mirror of the catalog on its own network puts the mirror's address in `modelCatalogUrl`. One that wants the catalog turned off gives `modelCatalogEnabled` the value `false`.